**Q: What does /claim-chart need before it charts an obviousness combination?**

Three things. For §103 obviousness, the `/claim-chart` skill in Anthropic's claude-for-legal repository requires a primary reference, one or more secondary references, and a documented motivation under *KSR Int'l Co. v. Teleflex Inc.*, 550 U.S. 398 (2007). A secondary reference is the one that supplies an element the primary lacks. The skill also tells Claude to flag four points: any explicit teaching, suggestion or motivation; any market or design-need motivation; a reasonable expectation of success; and secondary considerations such as commercial success or long-felt need. These requirements sit in Step 6 of the patent workflow, which applies only to invalidity charts.